**Why is there no Claude Code binary after I pip-installed the Claude Agent SDK on ARM64 Windows?**

*I was told the Python package ships with everything it needs. On my ARM64 Windows laptop it apparently didn't. Is my install broken?*

The Python Claude Agent SDK normally bundles a native Claude Code binary, but that depends on which form of the package pip installs. If pip installs the source distribution instead of a platform wheel, no binary comes with it, and ARM64 Windows is one example of where this occurs.

The fix is to install Claude Code natively on the machine. The Python SDK then finds it on your `PATH`. The same remedy applies on any other system where pip ends up with the source distribution of `claude-agent-sdk`.